**There are about five vendor sites I trust and one forum I never want cited. Which setting handles each case for a Claude Managed Agents agent?**

Two fields cover those cases, and both go on the `web_search` or `web_fetch` entry in the `configs` array of the agent toolset. `allowed_domains` is the strict option: the hosts you list become the only ones the tool can reach. `blocked_domains` works the other way, naming hosts the tool can never reach.

You choose one of the two per entry, because an entry can't carry both lists. If you allow only your five vendor sites, the forum is already unreachable for that tool. Managed Agents uses the beta header `managed-agents-2026-04-01`.

```python
{"name": "web_search", "allowed_domains": ["docs.example.com", "arxiv.org"]}
```